After reading a marketing email from Anthropic, a freelance web developer hits Reply and types out a question about his Claude account. Several days pass with no answer, and he considers sending a second reply to the same address in case the first was overlooked.

A second reply would not help. Anthropic's official marketing email addresses, which end in anthropic.com or claude.com, are outbound only: they exist to send messages. Their inboxes are unmonitored, so nobody is watching for what arrives there. The silence reflects how these addresses work and says nothing about his question. He should stop writing to the marketing address. If the email itself is what worries him, the "How to Get Support" guide in the Claude Help Center explains his options for further assistance.